To find out whether a domain is free, or whether a domain they own is working, a user can simply ask Claude, using wording like "is this domain free?" or "is my domain working?". No buying takes place inside the chat. These checks come with the Claude marketplace plugin named Domain for Anything by WeInc.